**`name` looks redundant when `type` already says bash. Safe to drop it from the Claude bash tool definition, or set it to something friendlier?**

Keep it, and keep it exactly as `bash`. A bash tool definition on the Claude API has two required fields, and they do different jobs. The `type` field identifies the tool version, which is currently `bash_20250124`. The `name` field has a single permitted value, `bash`, so alternatives such as `terminal` or `shell` aren't allowed. A correct definition reads:

```python
tools=[{"type": "bash_20250124", "name": "bash"}]
```

That name also appears as `"name": "bash"` in the `tool_use` blocks that Claude returns when it requests a command.